A maritime lawyer looks through Anthropic's 12 legal plugins for Claude and finds none for his niche, and a legal-tech founder he knows wants to build one. Anthropic acknowledged that every legal organization works differently and that no single set of plugins can cover every practice, and it describes the plugin and skill ecosystem as open protocols. By the time of the "Claude for the legal industry" release, early contributors including Box, Legal Quants, Lawve AI, and Thomson Reuters had already shipped skills, plugins, and style conventions of their own. The founder has a route in, since any partner can submit connectors and skills through the Directory. Builders can also explore community-maintained skills via Legal Quants and Lawvable.